A technician maintains the website of a regional museum and runs a Python agent that visits each exhibition page. He wants a log line per visit showing whether the server answered normally, how large the page was, and how long the step took. So far he has been timing the whole run by hand.

In the Claude Agent SDK for Python, the output dict of the built-in `WebFetch` tool already carries these details:

```python
{
    "bytes": int,
    "code": int,
    "codeText": str,
    "result": str,
    "durationMs": int,
    "url": str,
}
```

`code` is the HTTP response code and `codeText` is its text. `bytes` is the size of the fetched content in bytes. `durationMs` covers both fetching and processing the content, in milliseconds. `url` names the address that was fetched, and `result` holds either the answer to the prompt or the page text.